**Briefing: The CyberAgent Session at Code with Claude**

*Subject.* One Code with Claude session, listed on claude.com, concerns CyberAgent and its use of AI agents in software development. The speaker is the tech lead of MG-DX.

*Organizational background.* According to the session description, CyberAgent has driven the adoption of AI agents across the organization, and Claude Code is among those agents. The description says that the company did this without resorting to top-down mandates and that it preserved a culture in which engineers choose for themselves.

*What the speaker covers.* The description lists three topics for the talk:

1. **Process.** The MG-DX tech lead shares how they redesigned their development process around AI as a default assumption.
2. **Architecture.** The talk presents the agent and workflow architecture they built in order to move from "using AI" to "delegating to AI."
3. **Measurement.** The speaker also shows what those changes look like in the metrics.

*How the parts fit together.* The description works at two levels. Its claim about adoption without mandates applies to CyberAgent across the organization. The process redesign, the architecture for delegation and the metrics are the material that the MG-DX tech lead presents in the session itself. The two quoted phrases, "using AI" and "delegating to AI," mark the starting point and the destination of the shift that the architecture was built to support.